`~~calendar` and `~~email` are two of the placeholders that the legal plugin in Anthropic's knowledge-work-plugins repository uses for whatever tool a user connects in a category. The included MCP server for `~~calendar` is Google Calendar, and the included server for `~~email` is Gmail. Both categories list the same product under other options: Microsoft 365.